# How to read prompt cache usage from a streamed Claude response

Streaming a Claude Messages API response does not hide prompt cache statistics, but it changes where they arrive. A regular response carries them inside its `usage` object, while a streamed response reports them in the `message_start` event.

**Step 1: capture the two cache counters.** `cache_creation_input_tokens` is the number of tokens written when the request creates a new cache entry. `cache_read_input_tokens` is the number of tokens this request retrieved from the cache.

**Step 2: capture `input_tokens` and label it correctly.** The last cache breakpoint, the final point in the prompt marked for caching, splits the input in two. Everything ahead of it lands in one of the two cache counters: reads if it was cached already, writes if it is being cached now. Only what follows the breakpoint lands in `input_tokens`, and those tokens are not eligible for the cache.

**Step 3: add the three values.** This Python helper takes the usage values as a dictionary:

```python
def total_input_tokens(usage: dict) -> int:
    return (
        usage["cache_read_input_tokens"]
        + usage["cache_creation_input_tokens"]
        + usage["input_tokens"]
    )
```

**Step 4: check the helper against a known case.** A request with 100,000 tokens served from the cache, nothing newly written and a 50-token user message after the breakpoint reports 100,000, 0 and 50. The helper should return 100,050.

Log the three parts as well as the sum. The split matters for understanding both costs and rate limits, since `input_tokens` is typically far below the full input when caching is effective. A value of 50 beside a large read count shows a cache doing its job.